On Ubuntu, the Chromium delivered as a snap is unable to open a browser profile located under `/tmp`. Users there should either install the `.deb` package of Google Chrome or set `CHROME_PATH` to a build that is not a snap. The fix matters because a Chromium binary, supplied through `CHROME_PATH` or found as `google-chrome` / `chromium` on the `PATH`, is a requirement of the Browser Toolset Quickstart in the anthropics/claude-quickstarts repository.